# Forum thread: "My custom transport never gets used" (Anthropic Python SDK)

**Question**

I build my client with `DefaultHttpxClient` and give it both `proxy` and `transport`. The Claude API calls reach the proxy, but the transport does nothing. Is this a bug? All I want is to point a short script at our test server through the proxy.

**Accepted answer**

That's the defined behavior. When `DefaultHttpxClient` receives both arguments, the Anthropic Python SDK routes requests through the proxy and leaves the transport unused. Decide which one you need and pass only that.

For your goal, the transport isn't required. The server address is a setting on `Anthropic`, and the proxy is a setting on the HTTP client:

```python
from anthropic import Anthropic, DefaultHttpxClient

with Anthropic(
    base_url="http://my.test.server.example.com:8083",
    http_client=DefaultHttpxClient(
        proxy="http://my.test.proxy.example.com",
    ),
) as client:
    message = client.messages.create(
        model="claude-opus-5-6",
        max_tokens=1024,
        messages=[{"role": "user", "content": "Hello, Claude"}],
    )
```

If you'd rather keep the address out of the code, drop `base_url` and set the `ANTHROPIC_BASE_URL` environment variable.

You were right to start from `DefaultHttpxClient`. The SDK's HTTP library is `httpx2`, and this class (or `DefaultAsyncHttpxClient` for async code) preserves SDK defaults such as timeouts and connection limits, which is why it's recommended over a raw `httpx2.Client` or `httpx2.AsyncClient`. If only some calls need the custom client, apply it per request with `client.with_options(http_client=DefaultHttpxClient(...))`.

**Follow-up comment**

Why the `with` block?

**Reply**

It closes the client when the block exits. Without it, the underlying HTTP connections close when the client is garbage collected, which is the default. Calling `client.close()` yourself is the third option.